Hannah runs the website of a climbing gym. Its assistant answers member questions from a membership terms PDF that was uploaded to Anthropic some months ago. The cancellation period has just changed, and she asks her contractor to fix that one paragraph in the stored copy.

The contractor can't do that. The PDF lives in the Files API, the part of the Claude API that stores files, and a file uploaded there can't be edited. When the content changes, the new version has to be uploaded as a new file. In the Anthropic Python SDK, that means calling `client.files.upload()` again with the corrected PDF. The new file has a new file ID, the short identifier that requests send in place of the document.

The contractor saves the new ID, switches the assistant's requests to it, and only then deletes the old file.